Paybooc, the Claude plugin that provides Paybooc Shopping Rewards links and reward rates for partner online stores, excludes one category of goods. It is not used for cash-equivalent items. Gift cards and precious metals are the two examples of such items given in the plugin's Claude marketplace listing.